**Non-beta Models methods on Claude API version 2026-10-21**

The non-beta Models methods stop accepting beta headers in the tooling for API version `2026-10-21`. They drop `betas` (`Betas` in C# and Go, `.addBeta()` in Java), and `ant models` commands drop `--beta`. The same methods accept betas here:

- Python, TypeScript, Ruby: `client.beta.models`
- C#, Go: `client.Beta.Models`
- Java: `client.beta().models()`
- PHP: `$client->beta->models`
- CLI: `ant beta:models`

In the SDKs these return `BetaModelInfo` in place of `ModelInfo`.